`refreshAccessToken()` is the call that the Zoom plugin's Recording Download Pipeline retry code awaits when a Zoom recording download fails with HTTP 401. Once the refresh finishes, the code throws the original error again, which prompts the `async-retry` package to repeat the download. The same `throw` also handles every other error except a 404, which is stopped earlier.

```javascript
if (error.response?.status === 401) {
  // Refresh token and retry
  await refreshAccessToken();
}
throw error;  // Retry
```